**Design note: autocomplete and document context in an MCP chat app**

*Requirements.* A chat application connected to a Model Context Protocol (MCP) server needs two features. The input box should offer autocomplete options, and the app should be able to add a document's content to a prompt as extra context.

*Options.* An MCP server has three core primitives, and a high-level guideline exists for each. Tools give Claude new capabilities. Resources get data into an app for its UI or for context. Prompts create predefined workflows for users.

*Decision.* Both features will be built on resources.

*Reasoning.* Resources are app-controlled: the application code decides when to fetch resource data and how to use it. That data is typically destined for UI elements or for added context in a conversation, and the two requirements fall into those two categories.

1. For autocomplete, the app fetches data from a resource and populates the options shown in the UI.
2. For document context, the app retrieves content from a resource and augments the prompt with it.

*Alternatives considered.* A tool was set aside because neither feature is a new capability for Claude; each is a matter of getting data into the app. An MCP prompt was set aside because neither feature is a predefined workflow for users to run.

*Precedent.* The "Add from Google Drive" feature in Claude's interface illustrates the same pattern. Application code works out which documents to show, and application code takes care of injecting their content into the chat context. The planned features follow that division of work, with the app holding both the decision to fetch and the decision about where the data goes.